**My agent drives a desktop through Claude's computer use tool, and I'd love to cut down the back-and-forth for things like clicking a field, typing into it and then checking the screen. Does the newer version help with that?**

It does. The generally available version of the computer use tool, `computer_toolset_20260801`, offers batch actions. With batch actions, a click, a type and a screenshot can come back as one turn. Anthropic's changelog on claude.com gives the benefit as fewer round trips for the same work. Your click, type and check sequence matches the very example that Anthropic uses. If you are moving from an earlier beta version to get this, be aware that upgrading changes the request shape and tool handling.